"Which of these steps leaves something switched on for good?" asks the tech lead of a publisher's internal manuscript-formatting tool, reading the safeguards rollout for Claude Platform on AWS.

In an Enterprise Frontier Safeguards (EFS) setup, which is in beta, two steps can permanently turn on Access Transparency, a feature that records Anthropic personnel access to the data it covers. One is attaching a customer-managed key. The other is using customer-owned storage, the team's own bucket. Once on, Access Transparency can't be turned off; on Claude Platform on AWS it turns on for one workspace at a time, including when EFS is turned on for that workspace. Of the setup steps, only the key is optional. Attaching it is permanent and also turns off some features, so the lead checks what changes with a key before deciding.